**Q: I can't tell when I need an agent and when a fixed pipeline would do. Does Claude Academy's Vertex AI course address that?**

It has a lesson titled "Workflows vs agents". You will find it in the "Agents and workflows" module of the Claude Academy course "Claude with Google Cloud's Vertex AI", as the last lesson before that module's quiz.

The earlier lessons cover both halves of the comparison. Three of them deal with kinds of workflows: parallelization workflows, chaining workflows and routing workflows. Two more are Agents and tools and Environment inspection. "Agents and workflows" is the eighth module of the course, and the final assessment comes after it.